# Reading Empty Values in Compliance API Activities

The Claude Compliance API lists compliance activities through `GET /v1/compliance/activities`. Each record in the response's `data` array has a `type`, and in several types a missing or null value carries a specific meaning. Four of them are worth learning together.

**Seat changes.** A `claude_user_seat_tier_updated` record describes a change to an organization member's seat tier through a pair of fields. `previous_seat_tier` holds the tier before the change and `current_seat_tier` holds the tier after it. When `previous_seat_tier` is null, the member had no seat assigned beforehand. When `current_seat_tier` is null, the seat was removed.

**Plugin CLI permission ceilings.** A `cli_plugin_exec_policy_updated` record appears when an admin sets or clears the permission ceiling for one op of a plugin CLI. `max_permission` gives the new value, which is 'allow', 'ask' or 'blocked', and it is null when the admin cleared the policy. `previous_max_permission` takes the same three values and is null when the op had no policy before the change.

**Review cases.** A `compliance_review_case_responded` record means that a customer's response closed a review case through the Compliance API. The case appears in `case_id`, which is prefixed `rvc_`. The `determination` field is the customer's conclusion on the case as a whole: "no_violation", "violation" or "unspecified". A null `determination` means that the response contained no conclusion.

**Cowork sessions.** A `cowork_session_updated` record reports an update to the Cowork session named in `cowork_session_id`, a tagged ID such as "sess_01HX...". If the session was moved to a project, `claude_project_id` holds that project's tagged ID, for example "claude_proj_01HX...". The field is absent when the session was removed from its project.